Whenever the connection to its Claude agent breaks, a genealogy app throws away the research run and begins again from the first record. Users wait twice, and the developer wants the Rust backend to pick up where it left off with nothing missed or repeated.

Managed Agents (beta) supports a lossless reconnect to a session's event stream, meaning that no event is dropped across the break. It has three parts, starting from the session's events handle:

```rust
let events = client.beta().sessions().events();
let mut stream = events.stream(&session.id).await?;
```

First, open the stream again as above; it delivers only later events. Second, read the session's history with `events.list(&session.id).auto_pager()`, which supplies whatever happened during the break. Third, skip every event whose ID the backend has already handled. Apply the sequence whether the stream ended early or `try_next()` failed.